**Diff, please: preserved thinking on Amazon Bedrock (bedrock-runtime) versus plain Amazon Bedrock.**

Plain Amazon Bedrock omits five models that the bedrock-runtime listing includes:

- Claude Fable 5.2
- Claude Mythos 5.2
- Claude Mythos 5.1
- Claude Opus 5.6
- Claude Sonnet 5.6

What's left on Amazon Bedrock is Claude Fable 5.1, Claude Opus 5.5, Claude Sonnet 5.5, and Claude Haiku 5.5, against nine models on Amazon Bedrock (bedrock-runtime). Both listings are for the Messages API. Preserved thinking is the feature that determines which thinking blocks from earlier turns the model can use when your code sends them back.